Setting `enabled: false` under `workflows:` in the settings file turns off dynamic workflows (beta) on a self-hosted Claude Managed Agents server, but it leaves open workflow runs alone. A workflow run is an agent-written script that the server executes in the background. Any run already open continues until it finishes or until you end it with the `end-run` action of `cma-server sched`.